**When the email-agent demo first came out, was there any written guidance, or did people have to read the code to work out setup and configuration?**

Written guidance shipped with it. Version 1.0.0 of the email-agent demo in the anthropics/claude-agent-sdk-demos repository, dated 2025-08-01, had three kinds of documentation. A README gave setup and usage instructions. Environment configuration examples were provided as well. Finally, there was API documentation for `EmailSearcher`, the class in the release's TypeScript implementation. That 1.0.0 version was the initial release of the Email IMAP Search Script, which supported searching email over IMAP, a protocol for accessing mail on a server.